**Several groups rule for plugin availability on Claude Enterprise**

The several groups rule applies on Claude Enterprise when a member belongs to multiple user groups that have different availability settings for the same plugin. The most permissive setting is the one that applies. The order, starting with the most permissive, is:

1. **Required**
2. **Installed by default**
3. **Available to install**
4. **Not available**